A bus depot's lost-and-found tool asks `claude-opus-5-6` to file each item under A, B or C. Whenever the reply isn't one of those letters, a loop resends the identical request five times, and some items fail all five.

The Claude Messages API response carries a `stop_reason` field, and its value should choose the recovery:

- **`max_tokens`:** the response might have no `text` block. `claude-opus-5-6` has thinking on by default, and thinking tokens count toward the limit. Raise `max_tokens` and send the request again.
- **`refusal`:** Claude declined to respond, and the request can be retried on another model. The response also includes a `stop_details` object that identifies the policy category behind the refusal.
- **Any other value:** send the request again or report the failure.

The existing loop fits only the last case, so the developer branches on `stop_reason` before retrying.